Whether you'd be relying on a research preview depends on the product in which Claude will use your private Model Context Protocol (MCP) server. Building on Claude Platform means the answer is yes: the feature is at the research preview stage there. Using Claude Enterprise means the answer is no, as it is available in that product. The feature in question is MCP tunnels, which give Claude a path to MCP servers inside a private network.